**Q: Someone tidied up our Claude workspaces last week, and now new customers can't finish linking. The token endpoint says `unauthorized_client`. Related?**

It could well be. When the Linked billing (beta) code exchange at `https://auth.claude.com/v1/oauth/token` returns `unauthorized_client`, the cause is usually the setup of your OAuth app. There are three usual cases:

- The app has no operator service account, the account that your back end uses to send requests.
- The app has no default workspace.
- The workspace is archived.

Given the cleanup, check first whether the app's default workspace was archived, then confirm that the service account and default workspace are both still set. A wrong verifier, a wrong redirect URI, or an expired code returns `invalid_grant` instead.